**Q: For Salesforce close or created dates in Common Room, I assume I can filter with `op: "in"` and a duration. Is that right?**

No. According to the roi-attribution skill in the partner-built Common Room plugin, `op: "in"` with a duration returns nothing on CRM date fields. The skill has Claude use `between`, `after` or `before` with ISO dates instead.

The upper bound needs care. The `max` value should be the day after the window's last day, so a window covering all of September takes October 1 as `max`. If the window is already end-exclusive, meaning that its `end` date falls outside the period, that `end` date itself is used as `max`.